A project that has finished its first round of Claude API savings and is now weighing budgets, effort and model choice might ask whether anything from the earlier round should be treated as permanent. One lever is explicitly meant to be. It lowers what the project pays, does not degrade output, is put in place ahead of the tradeoffs that exchange cost for intelligence, and is left running from then on. That lever is prompt caching.